Priya teaches a weekend programming class with a mix of Linux, Windows and Mac laptops. Her setup handout has a step where students edit their `PATH` by hand so that typing `claude` in a fresh terminal starts Claude Code, and someone always gets it wrong.

Claude Code 2.1.361 (January 6, 2027) changed `claude install` on Linux, Windows and macOS to add `~/.local/share/claude/bin` to `PATH`, so `claude` works in a new terminal. With that version, her students run `claude install` and then open a new terminal.

One student prefers to manage `PATH` himself. He can opt out with the environment variable `CLAUDE_CODE_INSTALL_SKIP_PATH=1`. On Linux or macOS, that looks like this:

```bash
CLAUDE_CODE_INSTALL_SKIP_PATH=1 claude install
```